Grace leads customer support at a company on a Claude Enterprise plan. She wants every employee to have the same reply-drafting toolkit in Cowork, but reminders haven't worked: some people never set it up, and others delete it.

Required plugins solve this. A plugin is a package that extends what Claude can do, and on Team and Enterprise plans, administrators can require certain plugins for everyone in the organization. Grace asks an administrator to require the toolkit. A required plugin installs automatically in Cowork, so nobody has to find it or click **Install**. It shows the label **This plugin is required by your organization**, and employees can't remove it. An employee who notices an unfamiliar plugin with that label is looking at one that an administrator has required.